A solutions architect is reluctant to recommend any automation he cannot explain. His director wants Claude to handle specialized work, and he first wants to know what happens underneath and to see it running rather than read a description.

Anthropic's webinar "Agent Skills: Transform Claude from Assistant to Specialized Agent" covers both. On the architecture side, it explains how Agent Skills, the reusable packaging of workflows and expertise for Claude, work under the hood, ranging from Claude's VM (virtual machine) environment to skill loading and execution patterns. On the practical side, it includes live demonstrations of two kinds of skills in action: pre-built ones and custom ones. The demos include document creation and custom workflow automation. Since the session is on demand, he can watch it before making his recommendation.